Anything published after Claude's training cutoff has to be retrieved, whether it is a news story, a current event or a recently released docs page. The same goes for the contents of one particular URL. On the Claude API, Claude can send out a query or a URL, have Anthropic execute it on the server side, and get back results that carry citations. The tools that do this are web search and web fetch.